One word and one environment variable are what Anthropic's Theme examples plugin for Claude Code desktop says it looks for in Claude's replies and in the user's environment. The word is "merged", and none of what Claude says is kept. The variable is the desktop app's id for the session, and nothing else is read from the environment. The plugin's README also states that the text of the user's prompt is not read and that nothing is sent anywhere.